**We've set up a couple of channels in Chatway already and I can't remember which. Is there something in the Claude plugin that helps hook up the rest?**

Use chatway-connect-channels, one of the six skills in the WooCommerce Customer Support by Chatway plugin from the Claude marketplace. It connects four channels to a Chatway inbox: WhatsApp Business, Facebook Messenger, Instagram and email. Your situation is covered directly, because the skill checks which channels are already connected. It also explains each channel's requirements, so you can see what a remaining channel such as Facebook Messenger needs.